**A running timer for a construction bid**

Bids close at noon, so a contractor's Claude API agent, which gathers supplier quotes, needs to know how long it has been working. The developer's draft formats the minutes elapsed into the `system` string before every call.

Showing elapsed time is a sound idea when wall-clock time matters, but that placement is wrong: the clock is never delivered by rewriting `system`. It goes in a new message appended after the newest user message. Where the model accepts a mid-conversation system message, meaning a system message placed within the conversation history, use that form for the clock; acceptance depends on the model, so check first. The `system` prompt stays the same from call to call.

In Anthropic's published runs, telling the model that time matters and showing the clock shortened runs and lowered cost per task for a small score cost, so validate it on an eval.